**Attaching a local report to a ticket without leaving the session**

Each quarter, Noah generates a PDF with Claude Code, then opens a browser, finds the ticket and drags the file in by hand. He would like Claude to handle the upload.

File transfers to connectors in Claude Code cover this. A claude.ai connector is an MCP server connected through claude.ai, and when it supports file transfers, Noah only has to ask Claude and name the file:

```text
Attach ./reports/q3-summary.pdf to the ticket I opened today
```

If a permission prompt appears, he approves it. The feature is in beta and accepts files up to 499 MiB. It needs an interactive local session started in the terminal or VS Code, Claude Code v2.1.333 or later, feature-flag fetching on, Code Mode off, no custom `ANTHROPIC_BASE_URL`, and a connector added in claude.ai from the Anthropic Directory. On Team and Enterprise plans, an Owner must also turn on **File uploads to connectors**.